After a merger, two event-ticketing teams share one codebase but reach Claude through different providers: one through Microsoft Foundry, the other through Amazon Bedrock. Both want attendee complaints returned as JSON in a fixed shape, and the tech lead asks whether that is production-ready on each side.

The feature that fits is structured outputs, which make Claude's response follow a JSON schema sent with the request. It is a stable feature, and its status is stable on each of these platforms:

- Claude API
- Amazon Bedrock
- Amazon Bedrock (bedrock-runtime)
- Claude Platform on AWS
- Claude Models on Google Cloud (Anthropic managed)
- Claude Models on Google Cloud (Google managed)
- Microsoft Foundry

Both teams' providers are on that list, so each can adopt structured outputs for complaint sorting, using a model that supports the feature.